**`actor` holds one sender or `null`**

In a Safety Cases API (beta) message read, `actor` never holds more than one sender for the flagged message, and it is `null` when Anthropic recorded none. Code that processes the flagged messages of a Safety Case, the review Anthropic sends your organization, has to handle that empty value. The field reports the sender on Anthropic's record. Finding the person who wrote the prompt is a job for your own logs.